The `allowed_domains` and `blocked_domains` lists for `web_search` and `web_fetch` in Claude Managed Agents refuse several kinds of entry. IP addresses are rejected in any form. So are bare top-level domains and registry suffixes like `com` or `co.uk`, and single-label names like `intranet`. `localhost` is refused, along with hosts that end in `.localhost`, `.local`, `.internal`, `.localdomain` or `.invalid`. A name containing non-ASCII characters is rejected as typed and has to be supplied in its `xn--` Punycode form.